**Asking an agent to fix, commit and push**

Plain language is how you request a GitHub change from an agent in Claude Managed Agents (beta): describe the fix, the branch and the push in one sentence. This assumes a session with the repository mounted and an agent that declares the GitHub MCP server. The sentence travels as a `user.message` event, delivered in Python by `client.beta.sessions.events.send`.

```python
instruction = "Fix the type error in src/utils.ts, commit it to a new branch, and push it."

client.beta.sessions.events.send(
    session.id,
    events=[
        {
            "type": "user.message",
            "content": [{"type": "text", "text": instruction}],
        },
    ],
)
```